# Budget arithmetic: picking `budget_tokens` for Claude Sonnet 4.6 in the OpenAI Python SDK

On Claude Sonnet 4.6, a request made through Anthropic's OpenAI SDK compatibility layer (a way to test the Claude API with OpenAI client code) turns on thinking with an object of type `enabled` and a token budget. The same holds for every model apart from Claude 5 and later and Claude Mythos Preview, where the field is omitted. Two limits bound the budget: it must be at least 1,024, and it must be less than the output limit that the request sets. That limit can be `max_tokens` or `max_completion_tokens`, as both are fully supported.

| `budget_tokens` | Output limit | Meets the rule? |
| --- | --- | --- |
| 800 | `max_tokens` 4000 | No, under 1,024 |
| 1024 | `max_tokens` 4000 | Yes |
| 3000 | `max_completion_tokens` 3000 | No, it must be lower than the limit |
| 2000 | `max_completion_tokens` 6000 | Yes |

The last row in Python, where `client` is an `OpenAI` client with `base_url="https://api.anthropic.com/v1/"`:

```python
response = client.chat.completions.create(
    model="claude-sonnet-4-6",
    max_completion_tokens=6000,
    messages=[{"role": "user", "content": "Schedule five teams over four weeks."}],
    extra_body={"thinking": {"type": "enabled", "budget_tokens": 2000}},
)
```

`extra_body` carries the setting because the OpenAI SDK has no `thinking` parameter, so it travels as an extra field of the request body. The `model` value has to be a Claude model name. Adding `stream` and `stream_options` is fully supported, and so is `stop` for any non-whitespace sequence.

The number does not always take effect. Some models reject `enabled` in the native Claude API, and for those the layer converts it to adaptive thinking. A request that sends `enabled` to such a model must still include `budget_tokens`, but the value changes nothing.